**The final eval re-run confirmed our faster Claude API configuration, so I assume measurement is finished once we deploy?**

One check remains. After cutover, look at the production timing logs, and read them at the percentile chosen for the search. In a measured latency search, which weighs many changes to a Claude API workload on an eval, the hand-over reports seconds at one chosen percentile for each result and for the baseline, the setup you were running before. The production check uses that same percentile, so what you see in live traffic is the same measure you based the decision on.